Adding Databricks connectors to Claude begins with preparation on the Databricks side, which falls to a Databricks workspace admin. If the workspace limits which IP addresses can reach it, that admin has to allow Claude's addresses. In every case, the admin also needs to open the workspace Previews page and enable the option named Managed MCP Servers before the Claude organization owner adds the connectors.